**I used to get "Connection closed while thinking" in Claude Code, and long paragraphs appeared all at once. I heard 2.1.181 dealt with both. True?**

That's true. Claude Code 2.1.181 improved auto-retry so that an API connection drop in the middle of thinking retries automatically instead of showing "Connection closed while thinking". It also improved how long paragraphs stream: text now appears line by line, where earlier versions waited for the first line break before showing it. One more change in 2.1.181 was under the hood, an upgrade of the bundled Bun runtime to version 1.4.